**Installing the Slack plugin in Claude Code**

The Slack plugin installs in the Claude Code CLI by being cloned locally and loaded from its directory. The user clones the `slackapi/slack-mcp-plugin` repository from GitHub, changes into the new folder, and starts Claude Code with the `--plugin-dir` flag pointing at the current directory:

```bash
git clone https://github.com/slackapi/slack-mcp-plugin.git
cd slack-mcp-plugin
claude --plugin-dir ./
```